**Progress updates and exact text**

Progress updates (Claude API beta) are notes that supported models such as `claude-opus-5-6` write in `thinking` blocks before tool calls. The text that an update returns is a summary of the note, so it isn't suited to content that must be exact. When Claude has to show exact text during a turn, such as code, give it a tool that sends the user a message.